The beta Messages API reference documents the parameters of `computer_20251124` and `computer_20250124`, the two earlier, beta versions of Claude's computer use tool. Each version needs its own beta header on every request: `computer-use-2025-11-24` for the first and `computer-use-2025-01-24` for the second. That requirement belongs to the computer use tool alone. Bash or text editor tools declared in the same request do not need the header.